Testing a new integration, an aquarium's developer registers a fresh Slack channel for the animal-care team, sending only instructions. Most fields come back empty, and he suspects a partial failure.

This is the normal result from the Claude Tag API, the Claude Enterprise beta for configuring Claude as a Slack teammate. For a new channel set up with only `instructions`, the response shows `enabled`, `model`, `environment_id`, `guest_policy` and `reply_mode` as `null` in both `settings` and `sources`. `settings` holds only what the channel stores, and `sources` names the level each stored value comes from. The `sources.instructions` list points at the channel itself:

```json
"sources": {
  "enabled": null,
  "instructions": [
    {
      "type": "slack_channel",
      "slack_channel_id": "slch_011CZkZmRt4vNq8sHbYw2KdX"
    }
  ],
  "model": null,
  "environment_id": null,
  "guest_policy": null,
  "reply_mode": null
}
```

His test should accept those `null` values.